**Q: What happens if a pipeline runs the Anthropic Terraform provider with credentials from the wrong AWS account? We use both Claude Platform on AWS and Managed Agents on Bedrock.**

The provider stops. Both platforms require `aws_account_id` in the provider block, and on both the provider refuses to go on unless the AWS credentials it signs with belong to that account. Say a block declares `aws_account_id = "123456789012"` and the job supplies credentials for some other account: the provider stops instead of acting in that other account.

The rule is identical for `platform = "aws"` (Claude Platform on AWS) and `platform = "bedrock"` (Claude Managed Agents on Amazon Bedrock). It also holds for either credential source, the default AWS credential provider chain or the profile in `aws_profile`.